After months of using Claude Desktop on her Windows PC, a data analyst named Olga starts working in Claude Code. She has several MCP servers configured in the desktop app and has begun retyping each one by hand, because an older blog post told her that the import command didn't run on Windows.

That advice predates Claude Code 2.1.359 (January 5, 2027), which added Windows and Linux support to the command for adding MCP servers from Claude Desktop. Olga can check her version and then run the command:

```
claude --version
claude mcp add-from-claude-desktop
```

The first line shows the installed version, which should be 2.1.359 or later. The second is the command that gained the new platforms. Her colleague on a Linux workstation is covered by the same change.